What has to be in place before a Go program opens its first Claude Managed Agents session? An agent, the object that holds the model, system prompt and tools. The session's `Agent` parameter refers to an agent created beforehand, so the order is fixed: agent first, session second. For code that provisions with the Anthropic Go SDK, the required opening call is `client.Beta.Agents.New()`, whose returned ID is stored and reused by later sessions.